**What stays fixed and what grows in the loop**

Across the requests of Anthropic's Python thinking-with-tools agent for the Claude API, only the `messages` history changes. Three things are repeated each time on `claude-opus-5-6`: the tool definition `get_record`, the adaptive thinking configuration, and a system prompt, stored as `SYSTEM`, telling Claude to reflect on each tool result and plan its next step before it acts.

```python
thinking={"type": "adaptive", "display": "summarized"},
system=SYSTEM,
tools=[get_record],
messages=messages,
```

These arguments to `client.messages.create` sit inside a single function that the loop calls on every pass, named `send()`.